While drafting a bicycle repair manual, an agent looks up torque values on the web once and needs them for every later chapter. The chapter files that it reads are disposable after editing. As a workaround, the developer has been pasting the torque values back into the chat by hand.

The Claude API can protect one tool's output while clearing the rest. In the context editing beta, the `clear_tool_uses_20250919` strategy accepts `exclude_tools`, a list of tool names that are left out of clearing.

```python
response = client.beta.messages.create(
    model="claude-opus-5-6",
    max_tokens=4096,
    messages=messages,
    tools=[
        {"type": "text_editor_20250728", "name": "str_replace_based_edit_tool"},
        {"type": "web_search_20250305", "name": "web_search"},
    ],
    betas=["context-management-2025-06-27"],
    context_management={
        "edits": [
            {
                "type": "clear_tool_uses_20250919",
                "exclude_tools": ["web_search"],
            }
        ]
    },
)
```

With this Python SDK request, old text editor results can be cleared once the threshold is passed, while `web_search` is spared. The list holds the tool's name, `web_search`.